**Q: We're moving our webhook receiver to a new URL. Can I just refresh the MCP subscription with the new address? Same question for changing `severity` from P1 to P2.**

Neither edits the existing subscription. Under SEP-3415, the MCP Events Extension proposal created 2026-10-05, all four parts of the webhook subscription key (principal, `delivery.url`, `name` and `arguments`) are immutable for the subscription's lifetime. An `events/subscribe` call with a different value for any of them addresses a different subscription.

To change where events go or what you listen for, call `events/unsubscribe` for the old subscription, passing its `name`, `arguments` and `delivery.url`, and call `events/subscribe` for a new one. The rule avoids a case where `name` or `arguments` change in place while an upstream listener the server provisioned stays bound to the old values.